Before he presents an issue-fixing agent demo to his team, Olu, a QA lead, wants to read the broken program himself. His question is simple: which files hold the bug, and do tests already expose it?

For the Claude Managed Agents cookbook `CMA_orchestrate_issue_to_pr.py`, the sample code sits in `managed_agents/example_data/orchestrate` in the anthropics/claude-cookbooks repository. It consists of three files:

```
src/url_utils.py
src/blog.py
tests/test_urls.py
```

Together they contain a buggy `slugify()` function and the failing tests that catch it. So the tests exist already, and they fail at the start. The symptom is described in the mock bug report `issue_42.json`, where `Café Culture` becomes `caf-culture`. The cookbook zips the whole directory, these three files included, and hands it to the agent.